**How does the build-dashboard skill refresh a chart after a filter changes? One series or several?**

Both cases go through one function, `updateChart(chart, newLabels, newData)`, in the build-dashboard skill of the data plugin in Anthropic's anthropics/knowledge-work-plugins repository. It modifies the existing Chart.js chart: first the labels are replaced, then the data. To tell the two shapes apart it checks whether the first element of `newData` is itself an array. If so, `newData` holds multiple datasets and each inner array goes to the dataset at the same index. If not, the whole of `newData` becomes the first dataset's data.

```javascript
function updateChart(chart, newLabels, newData) {
    chart.data.labels = newLabels;

    if (Array.isArray(newData[0])) {
        // Multiple datasets
        newData.forEach((data, i) => {
            chart.data.datasets[i].data = data;
        });
    } else {
        chart.data.datasets[0].data = newData;
    }

    chart.update('none'); // 'none' disables animation for instant update
}
```